**Q: My HTTP library appends a fresh `anthropic-beta` line every time I add a value. I've heard servers keep just one of them. Will the Claude API drop my other betas?**

No. The Claude API reads every `anthropic-beta` header on a request, so this enables all three beta (experimental) features:

```http
anthropic-beta: feature1
anthropic-beta: feature2
anthropic-beta: feature3
```

It means the same as a single header with commas between the names:

```http
anthropic-beta: feature1,feature2,feature3
```

What you heard does hold on one platform. Claude Models on Google Cloud (Google managed) reads only one `anthropic-beta` header and ignores the others, so repeating the header doesn't work there. If your code may run against that platform, configure it to send the comma-separated form.